**Q: I finished coding the C# weather server from the MCP tutorial. How do I start it, and which localhost port should I open in my browser?**

Start it with this command:

```bash
dotnet run
```

You won't be opening a port in a browser, though. This Model Context Protocol (MCP) server is set up with the STDIO transport, through `.WithStdioServerTransport()`, so once running it listens for incoming requests on standard input/output. That design carries a warning: in a STDIO-based C# server, never call `Console.WriteLine()` or `Console.Write()`. They write to stdout, which corrupts the JSON-RPC messages and breaks the server. Use a logging library that writes to stderr or files. The project requires the .NET 10 SDK or higher.